Computer use in Claude Code is off by default for Team and Enterprise organizations. The feature, which Anthropic announced as a beta on December 4, 2026, lets users direct Claude to click and type in desktop apps they approve. An organization's Owners and Primary Owners are the people who turn it on, and they do so in Organization settings > Capabilities.